Ravi, an operations analyst, came in on Monday to find Claude Desktop closed on his Windows PC and his scheduled weekend report missing. His IT team had installed a newer version on Friday while the app was open.

The team blocks auto-updates with `disableAutoUpdates` and turns on the managed-configuration key `installedUpdateEnforcementEnabled` (since version 3.6556.1), which makes Claude restart itself to apply such a version. On Windows, Claude may not reopen after that, and the tasks of other signed-in users may end. If Claude stays closed, scheduled tasks and background work stop until a user opens it, so Ravi's fix is to open the app again.

Macs have a related case. On macOS outside third-party deployments, Claude closes instead of restarting if the keychain is locked and the device is locked or idle.